**Carrying `between_tools` over to Claude Sonnet 5**

*My refused Claude Sonnet 5.5 call had this, and I'm writing the retry to `claude-sonnet-5` myself. Keep it?*

```json
"thinking": {"type": "between_tools"}
```

It has to go, because Claude Sonnet 5.5 is the only model that accepts that type. You have two ways out, and they treat a fallback credit token differently.

Omitting `thinking` entirely is the only route on which the token can survive, and it survives only if the refused request sent `server-side-fallback-2026-07-01`. Without that on the original call, the token is lost here too.

Setting a thinking type that the fallback model accepts gives you a valid request, but the token doesn't survive that change. With no token involved, choose whichever option suits you.